Zoom-specific requirements and policies are the reason a human must review business logic in an AI-assisted skill contribution. The need to verify against official guidance is the reason security practices get the same treatment. These two explanations appear in the contributing guide for the Zoom Developer Platform Agent Skills, which ships with the partner-built Zoom plugin for Claude in the anthropics/knowledge-work-plugins repository.